**Getting the status code and headers of a Claude API error in Python**

An invoice-reminder writer for freelancers picks numbers out of error text with a regular expression, hoping to find the HTTP status. The trick is brittle, and it gives the developer no view of the headers that came with the failure.

When the Claude API returns an error response, the Anthropic Python SDK raises `APIStatusError`, which exposes both directly. The `status_code` attribute holds the status, and `response` holds the raw `httpx2.Response` with its headers:

```python
import anthropic

client = anthropic.Anthropic()

try:
    client.messages.create(
        max_tokens=1024,
        messages=[{"role": "user", "content": "Draft a polite payment reminder."}],
        model="claude-opus-5-6",
    )
except anthropic.APIStatusError as e:
    print(e.status_code)
    print(e.response.headers)
```

This class applies when the API did answer, with a 4xx or 5xx status. A failure to reach the API raises `APIConnectionError` instead. Both are subclasses of `anthropic.APIError`.